**Where text belongs in a Claude API conversation once prefill is gone**

A conversation sent to the Claude API is a sequence of `user` messages and assistant messages. For a long time developers could end that sequence with an unfinished assistant message of their own, which Claude then extended. The technique is called prefilling a response.

Claude 4.6 and later models, along with Claude Mythos Preview, refuse this arrangement: the request comes back with a 400 error. The rule concerns position. An assistant message in the middle of the history, such as an answer Claude gave three turns ago, remains valid, and only the final assistant turn is off limits. Models that came out before the 4.6 generation go on accepting prefills. Most uses of prefill stopped being necessary because model intelligence and instruction following improved.

Several old prefill jobs now belong in the user turn. Steering around needless refusals is one. Claude 4.6 and later models are much better at refusing appropriately, so a clearly written `user` message should be enough. Periodic reminders are another: in a very long conversation, the text that refreshed context or kept Claude in its role is injected into the user turn.

Resuming a cut-off answer follows the same pattern. The application quotes the tail of the broken output in a new user message:

```text
Your previous response was interrupted and ended with `[previous_response]`. Continue from where you left off.
```

Here `[previous_response]` is replaced with the final text that was received. When the interruption is caught by error handling or incomplete-response handling and the user experience would not suffer, the application can instead send the original request again.